**Organization-level switch for images and PDFs by URL**

Turning off images and PDFs by URL is an option in the Claude Console that an organization admin controls. For it to cover a self-hosted Claude Managed Agents server, the admin must change it in the organization that owns the server's Developer API key. Its reach is broad: every application in that organization is affected, and not just your server's agents.